The study-one-listing skill is part of Competitor Shop Tracker for Etsy, a plugin in the Claude marketplace. It looks closely at a single public Etsy listing, covering the title, tags, price, details and options, and then says what the seller can learn from it without copying. The skill is meant to be used when a seller sends the link to a competitor's listing.